The SDK's beta tool runner runs on a message thread unless set up otherwise, since a thread is its default. That default matters for server-side fallback, the beta Claude Messages API feature that retries a refused request on another model. On a thread, the API might skip a fallback model. An app that pairs the tool runner with `fallbacks` is exposed to this behavior without having chosen threads explicitly.